`PDF is password protected` and `The PDF file was not valid` are Claude Code errors for an attached PDF that couldn't be processed. Remove the password, or re-export the file from the application that created it, and try again. The non-interactive forms suggest a command-line conversion:

```text
PDF is password protected. Try using a CLI tool to extract or convert the PDF.
The PDF file was not valid. Try converting it to text first (e.g., pdftotext).
```

In an interactive session, the messages tell you to double press Esc and try again instead.